**Q: Our Claude Code bill on the API came in far above what I expected. Where should I look first?**

Two causes explain most surprises on an API or cloud-provider plan. One is long sessions that nobody cleared, since token costs grow with context size and stale context is paid for on every later message. The other is Opus left as the default model.

The two habits with the most impact address those causes directly. Have developers run `/clear` between unrelated tasks, and have them match the model to the job: Opus for most coding and complex multi-step work, and Sonnet, which costs less, for lighter, well-scoped tasks. In the terminal, `/model` switches models and also saves the choice as the default.